£8.4 million a year is the saving that the team estimated for a single distillery site, to be reached once they were in business-as-usual mode. Behind the estimate were reduced downtime and higher output at a William Grant & Sons facility. Anthropic's customer story credits those changes to Resolve, which IFS Nexus Black built on Claude.